An office manager at a surveying firm has inherited fifteen years of records: old spreadsheets, scanned contracts, slide decks and exported logs. She assumes she must convert the old files before an AI can read them. With Claude's Microsoft 365 connector, much of that conversion is unnecessary. When reading from SharePoint and OneDrive, Claude opens Word, Excel, and PowerPoint files, including the older .doc, .xls, and .ppt formats. It also opens PDF files and these plain-text types: .txt, .md, .csv, .tsv, .json, .xml, .html, .htm, and .log. She can leave the files where they are and ask Claude to analyze them without uploading anything manually. Files in any other format can't be read. SharePoint requires a work or school account, while OneDrive works with either that or a personal Microsoft account.